The Claude for Nonprofits fundraising skills, used in Claude Cowork, follow one working pattern. The user describes the task and shares the organization's documents. Claude then prepares a draft, cites its sources and states what is missing. The last step belongs to the user, who reviews the draft before using it. A development director asking for a grant report, for example, gets back a first version with the source of each figure shown and the gaps pointed out.